The finance lead at a startup selling a recipe chatbot asks whether they pay for old reasoning that no longer matches the chat history. The developer's home-made cost tracker charges for every thinking block sent.

On Claude models with preserved thinking, such as Claude Fable 5.1, billing depends on what happened to the block. The `input_transformations` response array, available on the Messages API with the beta header `thinking-binding-controls-2026-08-01`, shows which case applies.

Blocks listed as `thinking_dropped` were removed and are not billed. That holds whatever the `reason`: `prefix_binding_mismatch`, `model_binding_mismatch` or `organization_binding_mismatch`. Blocks listed as `thinking_mismatch_allowed` failed the history check but still reached the model unchanged, so they are billed. The tracker should exclude the dropped blocks and keep counting the allowed ones.